**Q: For per-request logging on the Claude API, I want to record why generation ended and how many tokens were cache- or thinking-related. Does the response give me that?**

It gives you both. The response from the Claude API's Create a Message endpoint carries a stop reason, which tells you why generation ended, and a `usage` object, whose token counts include cache tokens and thinking tokens. Take the exact field names and the possible stop reasons from the endpoint reference at `https://platform.claude.com/docs/en/api/messages/create.md`. If some of your requests stream their responses, that same reference lists the streaming event types your logger will need to handle.